In the `clearance` skill of Anthropic's `ip-legal` plugin (anthropics/claude-for-legal repository), matter workspaces, which keep context and outputs per legal matter, are off by default for in-house users, who get practice-level context. If they are enabled and no matter is active, the skill asks the user to say `practice-level` or to run:

```
/ip-legal:matter-workspace switch <slug>
```

It loads the active matter's `matter.md` and writes outputs to `~/.claude/plugins/config/claude-for-legal/ip-legal/matters/<matter-slug>/`. It is told never to read another matter's files unless `Cross-matter context` is `on`.